An application that forbids hate, privacy violations and violent crime must spell those needs out before Claude can moderate for it, so a developer begins by writing a prompt that defines them. In the layout of Anthropic's Python examples, a comment and three categories would appear as below. Each category takes its own line between `<categories>` and `</categories>`, and the comment fills `<message>{message}</message>`.

```
Message:
<message>It is a great time to invest in gold!</message>

Unsafe Categories:
<categories>
Hate
Privacy
Violent Crimes
</categories>
```